**Several plotly charts in one HTML file**

The report from the Claude Cookbook data analyst, a Claude Managed Agents agent, holds three or more plotly charts in a single `report.html`. To get that right, its system prompt tells the agent to load plotly from the CDN once, in `<head>`, and to build every chart as its own `go.Figure()`. Each figure is then embedded in the page with this Python call:

```python
fig.to_html(include_plotlyjs=False, full_html=False)
```